Whether you want only a report or also proposed repairs decides which Claude Code diagnostic to run. For a full checkup that suggests fixes and asks permission before applying them, open a session and enter `/doctor`. For a look at installation and settings health that is read-only, surfaces invalid settings files and needs no session, go to your terminal and run `claude doctor`.